When a command has to execute at a set moment during a Claude Code session, and has to execute every time that moment comes, the feature to use is a hook. A formatter that must follow each file edit and a check that must precede a tool call both fit this description. Claude Code attaches such commands to specific lifecycle points, and because hooks are deterministic, the command always runs.